SEP-2085 (created 2025-12-05, Final) lists four requirements for a proposal to amend Model Context Protocol (MCP) governance. The proposal must be submitted in writing with a clear rationale for the change. It must include specific language describing the modification to existing governance provisions. It must allow a comment period of at least five days before voting. Finally, it must be decided by a recorded vote of the Core Maintainers. Because the SEP is a historical record, changes made after its finalization do not appear in it.